**Q: We don't have Legacy ZDR. If we apply for EFS on Claude Platform, do we still get the exemption for those models that require data retention?**

No. The models that require data retention are called Covered Models, and the data retention exemption for them is part of the application only for an organization that already has Legacy zero data retention (Legacy ZDR). The exemption doesn't turn Legacy ZDR on.

Without Legacy ZDR, your application on Claude Platform covers Enterprise Frontier Safeguards (EFS, in beta) and Enterprise Data Controls. For an organization that does have Legacy ZDR, the same single application covers those two plus the data retention exemption for Covered Models.